**Q: Which embeddings does Anthropic's cookbook use for schema retrieval in text to SQL? I need to know what key to set up.**

It uses VoyageAI embedding models, so you need a Voyage key alongside your Claude API key. The Claude Cookbook guide "Text to SQL with Claude" (September 23, 2024) builds a simple Python `VectorDB` class for Retrieval Augmented Generation (RAG), meaning it finds the schema details relevant to a question before prompting Claude. The class reads the key from the `VOYAGE_API_KEY` environment variable and embeds text with the `voyage-2` model:

```python
import os
import voyageai

client = voyageai.Client(api_key=os.getenv("VOYAGE_API_KEY"))
query = "What is the average salary of employees in each department?"
embedding = client.embed([query], model="voyage-2").embeddings[0]
```

Stored schema text and incoming questions are both embedded with `voyage-2`.